**Briefing: the Superhuman Docs plugin for Claude**

*What it is.* Superhuman Docs is a plugin in the Claude marketplace, found at claude.com/marketplace/plugins/superhuman-docs. Its tagline is "Create, search, update docs and tables". The plugin connects Claude with Superhuman Docs so that a user's docs, tables and data become part of their AI workflow. The marketplace page carries an "Add to Claude" link.

*What the listing says a user can do.* The marketplace description names four kinds of work:

1. Create new docs and tables from simple descriptions.
2. Turn rough notes into polished, shareable write-ups.
3. Update existing tables and charts without leaving the conversation.
4. Search content directly from Claude, with no need to dig through the workspace.

These four claims come from the plugin's own listing. They line up with the three verbs in the tagline: the first is about creating, the third is about updating, and the fourth is about searching, while the second concerns turning notes into a finished write-up.

*What it contains.* The listing names 24 tools. Most of them fall into four families that are recognizable from their name prefixes: documents, pages, content and tables. Three general tools sit outside those families and open the list: `tool_guide`, `name_match` and `url_convert`. The other 21 tools all begin with `document_`, `page_`, `content_` or `table_`. The marketplace page gives the tools by name only, without parameters or individual descriptions.